Responsibility for errors in the "State of Electronic Music" report rests with the people who produce it, according to Audience Strategies founder David Boyle, who said that any mistake is "on us, not on AI." In practice, the team checks, edits and owns each piece of AI-generated content as it works with Claude. Audience Strategies calls this three-step practice of Check, Edit, and Own its "CEO method."